An internal ticketing tool launches an agent whenever an engineer clicks "investigate". The developer wants to save a reference to the run on the ticket and log what state it is in right after launch.

With Claude Managed Agents (beta), no home-made identifier is needed. A session is a run of an existing agent in an environment, and in the Go SDK `client.Beta.Sessions.New` returns an object that exposes both `session.ID` and `session.Status`.

```go
session, err := client.Beta.Sessions.New(ctx, anthropic.BetaSessionNewParams{
    Agent:         anthropic.BetaSessionNewParamsAgentUnion{OfString: anthropic.String(agent.ID)},
    EnvironmentID: environment.ID,
})
if err != nil {
    panic(err)
}
fmt.Printf("Session ID: %s, status: %s\n", session.ID, session.Status)
```

The ID is worth storing on the ticket, because later calls such as `client.Beta.Sessions.Events.Send` take it as an argument. Both fields are read after `err` has been checked.